# Code review: a build server's MCP task answer for Claude Code

A pull request makes an MCP server answer Claude Code's `tools/call` with a task, the handle for long-running work defined by the MCP tasks extension. Its description says that task state lives in the connection's memory and that the final output goes out through `notifications/tasks`. The proposed JSON-RPC `result`:

```json
{
  "taskId": "build 7f3a9c2e",
  "status": "working",
  "statusMessage": "Compiling, 40 of 212 files done",
  "createdAt": "2026-10-22T14:03:07Z",
  "lastUpdatedAt": "2026-10-22T14:03:07Z",
  "ttlMs": null
}
```

**Blocking: `resultType` is absent.** Add `"resultType": "task"`, otherwise Claude Code treats this reply as a plain result. Leaving out `content` is fine for a task object.

**Blocking: the ID contains a space.** A `taskId` must be printable ASCII without spaces, 1,024 characters at most, or the call fails with an error starting `MCP server "<name>" returned a malformed task handle for tool "<tool>"`. Use `build-7f3a9c2e`. That is also under 128 characters, the limit before Claude Code v2.1.332.

**Blocking: state is tied to one connection.** When a session is resumed, Claude Code asks about the same ID over a new connection, so lookups have to succeed there too.

**Blocking: the output is never read.** `notifications/tasks` is one of three methods Claude Code doesn't use, along with `tasks/result` and `tasks/list`. Move the outcome into the `tasks/get` responses, the replies to Claude Code's status polling.

**Minor: the progress text won't show.** `/tasks` ignores the `statusMessage` in this first answer and shows the one from the latest `tasks/get` response. Send it on every poll, since a response without it blanks the text. A status message from Claude Code can also appear in its place.